# How to add a public helper to the Anthropic SDK for Ruby

These steps follow the conventions in the CLAUDE.md contributor guide of the anthropic-sdk-ruby repository.

1. **Write the feature under `Anthropic::Helpers::*`.** That namespace holds the gem's hand-written features.

2. **Add a shim.** Short public names are alias shims at the top of `lib/anthropic/`. Existing ones include `streaming.rb` for `Anthropic::Streaming` and `bedrock.rb` for `Anthropic::BedrockClient`, as well as `vertex.rb`, `aws.rb`, `bedrock_mantle.rb`, `google_cloud.rb`, `foundry.rb`, `input_schema.rb` and `mcp.rb`.

3. **Register the files.** The gem has no autoload. `lib/anthropic.rb` is a single explicit list of `require_relative` calls, and new files go in it in dependency order.

4. **Declare any newly used standard library** in `manifest.yaml`. The Steepfile loads every entry there as an RBS library, so a stdlib that lacks RBS signatures must also be put in the Steepfile's exclusion list; otherwise `steep check` fails.

5. **Load optional gems lazily.** Runtime dependencies are the four range-pinned gems in the gemspec. Optional integrations (`aws-sdk-bedrockruntime`/`aws-sdk-core`, `googleauth`, `mcp`) are required inside the helper that needs them, and a missing one raises a `RuntimeError` or `LoadError` naming the gem to install.

6. **Supply all three type surfaces:** YARD-documented Ruby in `lib/`, Sorbet in `rbi/` and RBS in `sig/`. Repeat the YARD prose in the `.rbi` file and leave prose out of the `.rbs` file. Some older helpers lack a surface; when touching one of those, update the surfaces that exist.

7. **Model public value objects as plain classes** with explicit readers in each surface, as `Anthropic::APIRequest` and `Anthropic::APIResponse` do. Members synthesized by `Data.define` or `Struct` are invisible to language servers, Sorbet and Steep.

8. **Mention the helper in `helpers.md`.**